An iOS team at a retail app company finds that Claude in the desktop app can no longer build and launch their app on a simulated iPhone. The trouble began the week IT rolled out a new security policy for Claude Code.

That policy was based on Anthropic's example managed-settings policy for Bash sandboxing, the feature in which the operating system limits where Claude's shell commands can write and which hosts they can reach. On Claude Desktop v5.1231.0 or later, the example policy can also turn off Claude's iOS Simulator tools, depending on where the policy is deployed.

To give the tools back, the administrator sets `allowMobileSimulatorToolsOutsideSandbox` to `true`. The key's name describes the trade-off: builds and apps that Claude starts with the iOS Simulator tools run outside the sandbox, so the administrator should turn it on only if developers need those tools.